**Models covered by the extended output beta**

The extended output beta applies to batches on the Claude API and lifts the output ceiling from 128K to 300K tokens. Nine models qualify: Claude Opus 5.5, Opus 5, Opus 4.8, Opus 4.7, Opus 4.6, Sonnet 5.5, Sonnet 5, Sonnet 4.6 and Haiku 5.5. It is not available for Claude Mythos Preview, Opus 5.6, Sonnet 5.6, Opus 4.5 or Haiku 4.5.